**What order do I append things in for a second call with a new instruction?**

*My C# code review bot calls Claude twice. Before call two I'd like to tack on an extra instruction, and I keep second-guessing the sequence.*

With the Anthropic C# SDK, keep one `List<MessageParam>` and append three entries: the assistant's reply, the next user message, then a `SystemMessageParam` holding the new instruction. Call `client.Messages.Create` again with the same `System` value as the first call. Here `first` is the first response:

```csharp
messages.Add(new AssistantMessageParam { Content = first.Content.Select(b => new ContentBlockParam(b.Json)).ToList() });
messages.Add(new UserMessageParam { Content = "Now review the calling code." });
messages.Add(new SystemMessageParam { Content = "From now on, include type annotations." });

var second = await client.Messages.Create(new MessageCreateParams
{
    Model = "claude-opus-5-6", MaxTokens = 1024, System = "You are a code reviewer.", Messages = messages,
});
```

The beta path uses `BetaSystemMessageParam` for that third entry.